A used-car marketplace has packaged roughly 110 sets of instructions for Claude. Questions about trade-in values keep triggering the financing instructions, and the developer wonders whether to add a second summary to the trade-in package.

These packages are Agent Skills, and a second summary is not an option, because every Skill has exactly one `description` field in the YAML frontmatter of its `SKILL.md` file. Claude reads that field to choose the right Skill from potentially 100+ available ones. The fix is to give that single description enough detail for Claude to tell when this Skill applies:

```yaml
description: Estimate trade-in values from mileage, age and condition. Use when the user asks what a car is worth or mentions trading in a vehicle.
```

The valuation steps themselves are implementation details, so they stay in the rest of `SKILL.md`.